**`federated_actor` vs `federated_identity_actor` in Claude compliance activities: same thing?**

They are two distinct `actor` types in Compliance API activity records. A `federated_identity_actor` is a federated external workload that authenticated with a verified OIDC token. It carries claims verified from the presented JWT: `issuer`, `subject` and an optional `audience` array.

A `federated_actor` is an external identity vouched for by a trusted provider, which is either a cloud-provider gateway or a federation issuer the customer registered. It acts without an Anthropic-provisioned account or service account. Its `provider` object says who asserted the identity, with a `type` of `aws`, `azure`, `gcp` or `oidc`. The AWS form, for instance, includes `account_id` and `signed_principal`.